Two extra steps became unnecessary with the Claude Code release of April 9, 2026, version 2.1.98. Diagnosing a failed hook no longer depended on `--debug`, because the transcript's hook error carried the first line of stderr. Loading a skill supplied by a plugin no longer called for restarting Claude Code, since such skills were picked up by the command `/reload-plugins`.